`headersHelperTtlSec` and `headersHelperRefreshBufferSec` are integers in a Claude Desktop on 3P `managedMcpServers` entry that time the `headersHelper` script, which prints HTTP headers for the MCP server. The first is how many seconds the helper's headers are reused before the helper runs again, 300 by default. The second is how many seconds before that TTL expires the helper re-runs mid-session, 60 by default. Keep the buffer larger than the helper's typical runtime.

```json
"headersHelperTtlSec": 300,
"headersHelperRefreshBufferSec": 60
```